**`console.error` in a TypeScript MCP server**

`console.error(...)` is how a TypeScript Model Context Protocol (MCP) server writes log messages to stderr. Import `McpServer` from `@modelcontextprotocol/server`, create the server, and call `console.error` inside the handler passed to `server.registerTool`, before the handler returns its content. A host application captures stderr automatically for stdio servers, though not over Streamable HTTP.

```typescript
import { McpServer } from "@modelcontextprotocol/server";
import { z } from "zod";

const server = new McpServer({ name: "reports", version: "1.0.0" });

server.registerTool(
  "fetch_report",
  {
    description: "Fetch a report by id.",
    inputSchema: z.object({ reportId: z.string() }),
  },
  async ({ reportId }) => {
    console.error(`Fetching report ${reportId}`);
    return {
      content: [{ type: "text", text: `Report ${reportId} is ready.` }],
    };
  },
);
```